Where does the Claude Platform `ant` CLI keep its configuration, and which credential did it choose? One command answers both, and it also helps explain why a workload landed on an unexpected credential or workspace. It shows paths such as `~/.config/anthropic`, `configs/default.json` and `credentials/default.json`, the active profile, the workspace scope of the active token, and whether the chosen source is a profile, Google Cloud, federation, OAuth sign-in, or the API key environment variable.

```bash
ant auth status
```